**Design note: how content reaches Claude in Claude Code, before and after 2.1.277**

Claude Code 2.1.277 (September 18, 2026) changed several of the routes by which Claude gets information. The table sets each earlier route beside its replacement.

| Content | Earlier route | From 2.1.277 |
|---|---|---|
| Background task output | TaskOutput tool (deprecated) | Read tool on the task's output file |
| claude.ai artifact link | WebFetch | Artifact tool, when available |
| First turn in SDK or `-p` use | Waited on the per-directory CLAUDE.md lookup | Does not wait |

**Background output.** TaskOutput was removed outright. Two controls lost their effect with it: the `taskOutputMaxChars` setting and `TASK_MAX_OUTPUT_LENGTH`. Either one can be dropped from existing configuration.

**Project instructions.** AGENTS.md became a fallback. Claude Code reads it in a project that has no CLAUDE.md, and the "Project instructions" entry in `/config` changes this behavior.

**Subagent results.** What a subagent returns to the main agent began arriving indented, beneath a header that identifies it as subagent output. Marking it this way prevents text in the result from passing as the session's own instructions.

**Headless runs.** Headless use means running Claude Code with `-p`. Besides the faster start-up shown in the table, `claude -p` runs launched outside an SDK or IDE stopped making the background Haiku auto-title request. That removal was scoped to those runs.

The artifact row is conditional: the Artifact tool takes over from WebFetch for claude.ai artifact links only when that tool is available.